**MCP connector tools and the preserved-thinking comparison**

The MCP connector's tools count among the things the Claude API's preserved-thinking check compares when it validates earlier `thinking` blocks on models such as Claude Haiku 5.5. As a result, a captured request body that contains an MCP server's `authorization_token` is replayed with the token just as the harness originally sent it. Plan for this before recording: make the captures with a test-scoped token, and rotate that token afterwards.